**My lead wants a yes or no: will pre-warming speed up our extended-thinking endpoint?**

*We send `thinking.type: "enabled"` to a Claude 4.6 model through the Claude API.*

A yes or no isn't available in advance. Extended thinking, accepted only on Claude 4.6 and earlier models and on Claude Mythos Preview, is rejected with `max_tokens: 0`, so the pre-warm can't carry the thinking setting your real requests use. Thinking configuration is rendered into the prompt, and prompt caching matches on prefixes. Whether the warmed entry remains usable depends on where the model renders that configuration, and Anthropic's documentation doesn't state this per model. The pre-warm may help or may not. Tell your lead it needs a test: send the warm-up, then check `cache_read_input_tokens` on the first real request.